**Three messages from Claude Enterprise MCP tunnels and what each one means**

**`IP validation failed`**

This line appears in the logs of the proxy, the part of the tunnel stack that connects to your MCP servers. The proxy checked the server's address, found it outside every allowed range and did not connect. Out of the box, the RFC 1918 private ranges are the only ones allowed. If the server lives elsewhere, you can allow another address range. While inspecting the address, confirm the IP version too: the proxy uses IPv4 only when it connects to MCP servers.

**"Limit of 10 tunnels reached"**

claude.ai displays this when the organization already has the maximum number of tunnels. Count every tunnel that isn't archived. Research preview tunnels in claude.ai belong in that count, one each, until they are archived.

**"Limit of 2 certificates reached"**

The certificates in this claude.ai message are certificate authority (CA) certificates, and a tunnel may have two. The same maximum can also show up as a failed setup run. Expiry does not free a slot. A CA certificate that lapsed but was never revoked still counts, so look for an unused CA and revoke it.

Tokens follow the same rule. A tunnel allows 20 connect tokens, which tunnel clients use to connect, and 20 setup tokens, which the setup component uses to manage CAs. A token keeps its place in that count until someone revokes it, whether or not it has expired.